An illustrator, Wen, chose pale lavender text on a slightly darker lavender bubble for Claude's replies in the Desktop app's Code tab. Her Claude Code mod loads, other parts of her style appear, and no error shows up, yet the replies use the app's ordinary colors.

The cause is contrast. A mod passes its message look to `$.theme.set` as a `style` object (Claude Code v2.1.329 or later in the Code tab). When text has less than 3:1 contrast with its background, that message, heading, or tool row shows in the app's own colors instead. `$.theme.set` reports no error in this case, so catching errors around the call reveals nothing.

Wen picks a `color` and `backgroundColor` for `AssistantMessage` that are further apart, such as `#1c1c1f` text on `#e9e9ec`. She then looks at the conversation in both light mode and dark mode to confirm the colors show in each.